Before writing any application code, Wei wants a quick terminal check of whether his nonprofit's staff are prevented from asking for one connector.

A single curl call to the Claude API's Get Connector Request Block endpoint does it. He sets `DIRECTORY_CONNECTOR_ID` to the connector's `mcpd_` directory listing ID and `ANTHROPIC_API_KEY` to an accepted credential, such as an Admin API key with `read:connectors`:

```bash
curl https://api.anthropic.com/v1/organizations/connector_request_blocks/$DIRECTORY_CONNECTOR_ID \
    -H 'anthropic-version: 2026-10-21' \
    -H 'anthropic-beta: ce-connectors-2026-09-16' \
    -H "Authorization: Bearer $ANTHROPIC_API_KEY"
```

A 200 response carries the Connector Request Block, the object that stops members from asking for that connector. A `404` comes back when the connector is not blocked or the beta header is missing. The Connectors API is in beta for Claude Enterprise organizations only, not Claude Platform (Claude Console) organizations or those with HIPAA readiness enabled.